**Q: Which video model does Claude pick by default with the `quickdesign` skill?**

`seedance-2.0-r2v`, the reference-to-video form of Seedance 2.0. The `quickdesign` skill makes it the default for any UGC, talking-avatar, promo, explainer or multi-scene work, whatever the duration or segment count. According to the skill, R2V handles 4-15s single shots just as well as multi-segment work, so a short script is no reason to drop to `seedance-2.0-i2v`. Starting on R2V also preserves the features the skill depends on: `@Image1` reference labels in prompts, multiple `--reference-image` flags, and `--reference-audio` for voice continuity. Claude is told to leave R2V in only two cases: the user explicitly opts in to something else, for example "use Sora 2", or R2V is unavailable in the registry.